**Q: After a `pause_turn` response I assume I have to add a user message like "Continue." so the conversation alternates. Is that right for the Claude API?**

That assumption is wrong here: do not add the extra user message. The API returns `stop_reason: "pause_turn"` when its sampling loop for server-side tools, such as web search or code execution, reaches the iteration limit. To resume, append the paused response unchanged as an assistant message and send the request with that message last. The API detects the trailing `server_tool_use` block, the content block that records a server-side tool call, and resumes automatically. In the Python SDK, the only addition to the history is this line:

```python
messages.append({"role": "assistant", "content": response.content})
```